**A forecast that doubles the cost of repeated context**

The developer of a board-game rules helper sends the same long rulebook with every question to Claude Sonnet 5.5. Her forecast, written at the model's launch, charges $0.20 USD per million tokens for rereading that text, and it seems high beside Anthropic's benchmark costs.

Prompt caching is the Claude Platform feature for repeated context, and tokens served from the cache are billed as cache reads. For Claude Sonnet 5.5, the current cache-read price is $0.10 USD per million tokens, down from the launch price of $0.20 USD. Anthropic's costs for the September 24, 2026, Sonnet 5.5 runs apply the current price to each run's recorded token counts.

She should change the rate to $0.10: 50 million cache-read tokens then cost $5 instead of $10. That rate belongs to Claude Sonnet 5.5, since cache-read prices differ by model.